Calling the freee API through MCP requires knowing both what the API offers and how to issue the calls. Detailed API references cover the first need, and a guide to making API calls with freee-mcp covers the second. Both come with freee's official plugin in the Claude plugin marketplace, whose listing also mentions task recipes alongside the API references.